**Availability of the preserved-thinking betas by platform**

The betas related to preserved thinking, the feature that binds thinking blocks to their conversation on models such as Claude Fable 5.2, keep the same names on every platform that offers them. Availability differs, and each beta's own page lists its platforms. Where the controls are not offered, the opt-in test that sets `drop_block` on replayed requests does not apply. A 400 from the check is then handled by stripping the thinking and retrying, and the strip is recorded and persisted.